**I'm new to Anthropic's Compliance API and just spotted `multi_file_format=zip`. I figured that makes any Artifact version with several files download as a ZIP. Is that how it works?**

Not for every Artifact. The option belongs to the Download Code Artifact Version Content endpoint, `GET /v1/compliance/apps/code/artifacts/{artifact_id}/versions/{version_id}`, which streams one version of an Artifact. With `multi_file_format=zip`, a version that has more than one file is returned as a ZIP archive of those files. Two kinds are excluded: a Claude Doc and a Claude Sheet, meaning Artifacts whose `artifact_type` is `claude_docs` or `claude_sheets`. The ZIP behavior therefore needs the option to be set, a version with more than one file, and an Artifact outside those two types.